The Strict Mode rule text in the Prior Authorization Review Skill's `rubric.md`, in Anthropic's anthropics/healthcare GitHub repository, is what an organization uses to update Step 3 of "How to Apply These Rules" when it wants to enable DENY recommendations. It reads:

```
If provider not verified → DENY
If any codes invalid → DENY
If required criteria NOT_MET → DENY (only use PENDING for INSUFFICIENT)
```

Strict Mode is an optional customization. The rubric's default, Lenient Mode, recommends PENDING in all three of these situations.